Mei, a backend engineer, can't reach her desktop coding session from her phone at all. Her shell exports `DISABLE_TELEMETRY`, and her organization requires Trusted Devices.

Claude Code's Remote Control is the feature that connects a session on her machine to claude.ai/code and the Claude app. In an organization that requires Trusted Devices, Remote Control is unavailable for as long as `DISABLE_TELEMETRY` or `DO_NOT_TRACK` is set. The fix is to unset whichever of those two variables she has set:

```bash
unset DISABLE_TELEMETRY
```

A colleague who had set `DO_NOT_TRACK` would unset that one. If Mei's sessions still fail to connect automatically after the change, she runs `/config` in Claude Code and turns on **Enable Remote Control for all sessions**.